A workshop facilitator wants a sketching board and a to-do tracker for her sessions, and she would like to know what difference richer tooling makes to what Claude builds in claude.ai. Anthropic showed both kinds of app in its November 12, 2025 article "Improving frontend design through Skills," built without and with the web-artifacts-builder skill, which guides Claude to use multiple files and technologies like React, Tailwind CSS and shadcn/ui. Without the skill, Claude output a very basic whiteboard interface. With it, Claude generated a much cleaner and more featureful application that included drawing different shapes and text. The task manager followed the same pattern. It was functional but very minimal without the skill, and more featureful out of the box with it, including a "Create New Task" form for setting a Category and Due Date on tasks.